When an organization member has asked for a higher spend limit and that request is waiting in the pending state, it can be granted programmatically through the Claude API. Take the request's ID, place it in the URL as `spend_limit_increase_request_id`, and send a POST to the path that ends in `/approve`. This beta operation is named Approve Spend Limit Increase Request, and its full route is:

```
POST /v1/organizations/spend_limit_increase_requests/{spend_limit_increase_request_id}/approve
```